Montgomery County Food Bank in Texas used Claude to decide what its warehouse should sort, according to its Claude customer case study. Claude parsed exports from the food bank's older inventory system to show which items in mixed loads were worth sorting in house. The food bank sent pallet-size cartons of the remaining items to other agencies, so that staff and volunteers could stay focused on food.